**How to create a Claude profile and pick a username**

Claude profiles and usernames are in beta on Ultra plans. Profiles aren't available in Claude Mobile, and setup happens at claude.ai.

Decide on two things before you begin: the account and the name. Each Claude account gets one username, your unique public @name, and it is tied to the account you choose it on. You can't change or transfer it afterward.

1. Sign in at claude.ai to the account that should keep the username.
2. Click your initials or name in the lower left corner.
3. Select "Create Claude profile."
4. Look at the email address shown and confirm that it belongs to the account you intend to use.
5. Type the name you want under Username.
6. Fill in a name, bio, and links if you want them. They are optional.
7. Turn on Public profile if your account can have one and you want the profile public immediately. A public profile needs a Pro, Max, or Ultra plan and isn't available in all regions.
8. Read the terms and agree to them to continue. Choosing a username means you accept the terms shown at that step.

The name you enter in step 5 has to meet these format rules:

- Its length is between 2 and 30 characters.
- It can include lowercase letters, numbers, and single hyphens.
- It contains two letters or more.
- Its first and last characters are each a letter or a number.
- No run of consecutive digits is longer than six.

The username you end up with can't be sold and doesn't verify who you are, and Anthropic may change, remove, or reassign it.